Priya maintains a small web shop and has been fixing a broken checkout form by pasting code into a chat assistant, copying the answer back into her editor, running it, and pasting the error in again. She wants something that handles the whole cycle itself.

Claude Code fits because it runs in her terminal as an agentic loop, a repeating cycle that starts from her prompt. She types a request such as "fix the checkout form's validation." Claude first gathers the context it needs. It then takes action, for example by editing a file or running a command. Finally it verifies the results and decides whether they achieve what her prompt set out to do. The editing, running and checking that Priya was doing by hand are steps of the loop, though her permission mode decides which actions need her approval first.